# What a shared Claude chat reveals and what it withholds

Sharing a chat in Claude creates a snapshot, a view of the conversation that is reached through a link. A snapshot has two kinds of boundary, one set by time and one set by type of content.

The time boundary is the moment of sharing. All messages sent before that moment are in the snapshot, and so are any artifacts among them. Messages sent later stay private by default.

The content boundary separates the conversation from the material behind it. An attached file is left out of the snapshot and remains private. Viewers do see the conversation and Claude's responses, so a passage that Claude quoted from the file in a response is readable even though the file is not. MCP (Model Context Protocol) integrations follow the same pattern. The raw data that MCP tool calls retrieved stays hidden, while the conversation and the final chat output are shown.

Personal Finance, in which Claude uses a person's linked accounts, shows how much can appear on the visible side. If Claude used those accounts in the chat, the snapshot displays the person's messages and Claude's responses together with any account figures they contain. A chart or artifact that Claude made can also appear, with its figures.

| Content | In the snapshot? |
|---|---|
| Messages and artifacts from before sharing | Yes |
| Messages sent after sharing | No, private by default |
| The attached file itself | No |
| Raw MCP tool call data | No |
| Personal Finance account figures in messages or responses | Yes |